**Why a saved file cannot replace the reply**

"A document only on disk has been neither seen nor checked" is the reasoning behind one output rule in the Claude for Manufacturing plugin. Since the person reads the reply, Claude is instructed to put the complete text of each document there. An extra copy may also be saved, provided it is a Word or Excel file and not `.txt`, but it can only accompany the reply. The instruction appears in breakdown-to-next-report, the skill that runs from a machine breakdown to the next production report.